**Troubleshooting: an Admin API member list stops at ten entries**

*Symptom.* A script lists organization members through the Claude Admin API, the API for managing an Anthropic organization, with a limit of 10. It returns ten people although the organization has more. The cause depends on the client.

*The `ant` CLI.* With `ant beta:organization:users list --limit 10`, the output is behaving as designed. On the Admin API's member, invite, workspace, workspace-member and API-key lists, `--limit` is a cap on results. Most other `ant` list commands treat `--limit` as the page size and use `--max-items` for the cap, so a habit from those commands misleads here. Raise the value to see more entries.

*curl or raw HTTP.* Each call to `GET /v1/organizations/users?limit=10` yields one page. The script has to follow cursor pagination and send further requests to get the rest.

*Ruby SDK.* Check whether the code reads `.data` on the result of `client.beta.organization.users.list(limit: 10)`. That attribute is a single page. Switch to `.auto_paging_each`, which continues through the remaining pages.

*PHP SDK.* Look for `->getItems()` on the result of `$client->beta->organization->users->list(limit: 10)`, since it also returns one page. Replace it with `->pagingEachItem()`, which auto-pages in version 0.55.0 and later.

*Rust SDK.* Awaiting `client.beta().organization().users().list(UserListParams::new().limit(10))` with `.await` produces one page, and `.auto_pager()` is the form that goes through them all. The Rust crate exposes the Admin API after `cargo add anthropic --features admin`.